**Can agents on one Managed Agents team pin different geographies?**

They cannot. When a coordinator in Claude Managed Agents (beta) hands work to the agents listed on its roster, the whole team has to agree on inference geography. Either every agent, the coordinator included, is pinned to one identical geography, or the pin is left off everywhere. Before adding an existing agent to a roster, compare its pin with the coordinator's and with those of the other members. The field to compare is `model.inference_geo` on each agent's configuration.